After replacing its Claude API key, the team behind a release-notes generator exports the new value as `ANTHROPIC_API_KEY` on the build machine. The Java job keeps sending the old key. An old launch script turns out to contain `-Danthropic.apiKey=` followed by the previous value.

This is the order that the Anthropic Java SDK follows. A system property, which the `-D` flag sets on the Java command line, takes precedence over its matching environment variable. `anthropic.apiKey` beats `ANTHROPIC_API_KEY`, `anthropic.authToken` beats `ANTHROPIC_AUTH_TOKEN`, and `anthropic.baseUrl` beats `ANTHROPIC_BASE_URL`.

The fix is to remove the flag from the script, not to update it. A credential set outside code belongs in its environment variable, because other users of the same computer might be able to read the command line. With the flag gone, `AnthropicOkHttpClient.fromEnv()` picks up the key from `ANTHROPIC_API_KEY`.